A freight brokerage runs its carrier-negotiation assistant on Claude Platform on AWS, while a sister company calls Claude through Google Cloud. Both want to send only the newest message per turn, ideally with shared code.

Message threads do this, and the beta is offered on four platforms: the Claude API, Claude Platform on AWS, Claude Models on Google Cloud (Anthropic managed) and Microsoft Foundry. Its status is beta on each one.

Turning it on takes two additions to a Messages API request: the `thread` parameter and the beta header `message-threads-2026-08-12`. When you set `thread` yourself, the header goes on every request of the thread. In the Python SDK the header is passed through `betas`:

```python
client = anthropic.Anthropic()

first = client.beta.messages.create(
    model="claude-opus-5-6",
    max_tokens=1024,
    system="You help brokers negotiate freight rates.",
    messages=[{"role": "user", "content": "Draft an opening offer for this lane."}],
    thread={"type": "create"},
    betas=["message-threads-2026-08-12"],
)
```